**Keeping a long table on the slide**

A `pptxgenjs` table that spills across several slides disregards its placeholder and overruns the slide edge, according to the pptx skill in `anthropics/skills`. Keeping it in place takes explicit `x` and `y` values, plus `autoPageSlideStartY` set to the same value as `y` so continuation pages do not start from the top margin. The layout needs a `margin` with a bottom that clears the footer, and the extra slides get their titles via `slide.newAutoPagedSlides`. Even a table that fits on one slide needs `w`, since x and y are all that `addTable({ placeholder })` reads from the placeholder.